The `multiagent` field in Claude Managed Agents (beta, header `managed-agents-2026-04-01`) holds a coordinator's roster, meaning the subagents it can delegate to. It lives at the top level of the agent's own configuration. Two places look plausible and are wrong: the arguments to `sessions.create()` and the agent's `tools[]` array. Setup therefore has two steps in a fixed order. First, update the coordinator agent so that it carries `multiagent`. Second, start a session that references that coordinator.